The `mid-conversation-output-config-2026-07-01` header enables per-message effort, a beta feature for changing Claude Fable 5.2's effort level inside a conversation while keeping the prompt cache. Once a new level is set, it stays in force until another change replaces it. Per-message effort is available only on certain platforms. Where it is missing, send a new top-level `effort` value on the next request, and be aware that doing so can invalidate the cached messages.